Refusal is the Claude API's word for a response that a safety classifier declined. Safety classifiers are checks that examine requests as well as responses. The call still succeeds and the message has its normal shape, but it holds either no answer or only the part written before the decline. An app recognizes the case by one value: `stop_reason` equals `refusal`.